**I just started using Claude at work, and a coworker mentioned that Claude Marketplace has thousands of connectors and plugins. That sounded high to me. Is it really that many?**

Your coworker is right about the scale. When Anthropic announced that Claude Marketplace was available, it said you can choose from more than 2,000 connectors and plugins. Anthropic gave the figure as a single count, "more than 2,000," covering connectors and plugins together. Connectors and plugins are one of the three categories in Claude Marketplace. The other two are Claude-powered agents and products, and service partners. The count of more than 2,000 refers to the connectors and plugins category.